A book-length draft or a very large generated file may call for as many as 128k output tokens from a Claude 4+ model. A C# application using the Anthropic SDK asks for that much room by raising the output limit on its `client.Messages` request and delivering the request over the streaming path. The property holding the limit is `MaxTokens`, and the value for 128k is written `128000`.

```csharp
MaxTokens = 128000,
```